**Question:** I'm trying to understand how decisions get made in the Model Context Protocol project. When a proposal is labeled "Rejected", who was it that said no?

**Answer:** The Core Maintainers said no. Proposals for major changes to the Model Context Protocol (MCP) are called Specification Enhancement Proposals (SEPs), and the Rejected status is defined as a SEP rejected by the Core Maintainers. They are the same group that carries out formal review of a SEP with the In-Review status. Other endings have their own labels: an author who pulls a proposal leaves it Withdrawn, and a SEP without a sponsor that is closed after 6 months is Dormant.